Uncommitted changes can disappear from a cloud thread in a Claude Code project (public beta on Pro, Max, Ultra, Team, and Enterprise plans), so have Claude commit and push as it goes whenever a task is long. The loss can happen when a thread has to carry on from a fresh clone. The cause is the thread's cloud sandbox, which is paused between turns; when resuming it fails, the fresh clone takes its place.